Aleph is a Claude Marketplace plugin that links Claude to live finance data. Its listing names four things users can do with it: ask questions in plain language, build reports, run analysis, and power automations across tools. The listing adds a claim about provenance, stating that every output is traceable back to where its underlying data came from.